**Worked example: compacting a long coding session while it continues**

A coding assistant on the Claude API has just sent a request containing messages 1 to 41, the last of them a `user` turn. The team wants those messages summarized without pausing the session and without rewriting sent history. On-demand compaction (beta `compact-2026-09-04`) is the append-only form for both background compaction, where the summary is written while turns continue, and keep-tail compaction, where recent turns stay verbatim. Model support differs by platform.

1. **Reuse the sent request.** The compaction call carries messages 1 to 41 unchanged, with the same model and the same `system`, `tools` and `thinking` settings. It adds `"compaction": {"type": "summarize"}` and a `max_tokens` with room for a summary.
2. **Check the seam.** Message 42, the assistant's reply, will be the first kept message. Kept turns have to come directly after the summarized ones, and the first of them cannot be a message that the API would merge into message 41. A message with the same role, or one with `role: "system"`, would be merged. Reusing exactly the messages of a sent request is how the application meets these conditions.
3. **Send the beta header.** `compact-2026-09-04` goes on this call.
4. **Carry on.** The user asks two more questions, producing messages 43 to 46. Those turns run against the complete history, starting from message 1, and nothing already sent is edited.
5. **Read the result.** The response has `stop_reason: "compaction"` and a single signed `compaction` block, with no other content.

On the next request the application drops messages 1 to 41, puts the block first as an `assistant` message of its own, and keeps everything from message 42 onward. That request needs the beta header too, as does every later request that includes the block.